Mateo tried Claude Code once. He typed "fix the login bug", got a confident answer about a function that does not exist in his project, and closed the session for good.

A result like this is usually a context problem rather than a model problem, according to Anthropic's Claude Code champion kit. Three steps typically resolve it. Mateo @-mentions the relevant files, using references such as `@file` or `@directory/`. He runs `/init`, which generates a `CLAUDE.md` file where he can add the team's conventions and test commands. He also pastes the actual error output instead of describing it. A teammate who wants to change Mateo's mind can sit down with him and re-run his original prompt with the proper @-context, so that he can compare the two answers.